The office manager at a fire-sprinkler service company types a short request: hook up our field service software. What she actually wants is to see open jobs each morning.

The build-connector skill in Anthropic's Small Business plugin tells Claude to build only what was scoped, whatever the build path. It contrasts two scopes:

```
Bad:  Connect ServiceTrade.
Good: Pull open work orders daily, with customer, description, and assignee,
      so they appear in the morning brief.
```

The first is a project with no definition of done. The second is, in the skill's words, "buildable this afternoon and testable against a known answer."

Nothing is closed off by starting narrow, since more endpoints can be added when something needs them. Building the whole API surface up front means securing and maintaining code that nothing uses.